**Which Office files Claude can touch during a multi-app task**

To have Claude pull numbers from an Excel model into a PowerPoint slide, both the workbook and the presentation need to be open at that moment. The same holds for a Word memo drafted from spreadsheet data. Reading and writing are limited to files currently open in Excel, PowerPoint, or Word. This is a current limitation of working across apps with the Claude for M365 add-ins, a paid-plan feature that is not supported through Amazon Bedrock, Google Cloud Vertex AI, Microsoft Foundry, or an LLM gateway.